**Jitter connector for Claude: which tools deal with files, folders and workspaces?**

Seven of the tools on the Jitter connector's listing in the Claude marketplace fall into that group. Two are named for files: `create_file` and `list_files`. Four are named for folders: `create_folder`, `rename_folder`, `delete_folder` and `list_folders`. One is named for workspaces: `list_workspaces`. These sit within a list of 17 tools that the connector gives Claude for working in Jitter, the motion design platform. Connecting requires a Jitter account and approval of file access, including write access, and the listing says that Claude acts only on files in that account.